Marguerite is building the form-rendering part of an MCP client. A long-running job has paused to ask the user a question, and she needs to know how the question is laid out so that she can draw the prompt and the field.

In SEP-2663, the Model Context Protocol (MCP) Tasks Extension proposal (created 2026-04-27, status Final), a task with status `"input_required"` carries its questions in the `inputRequests` field of a `tasks/get` response. The proposal's example shows an object of keyed requests, each with a `method` and `params`:

```json
"inputRequests": {
  "name": {
    "method": "elicitation/create",
    "params": {
      "mode": "form",
      "message": "Please enter your name.",
      "requestedSchema": {
        "type": "object",
        "properties": {
          "name": { "type": "string" }
        },
        "required": ["name"]
      }
    }
  }
}
```

Here the key is `name`, `message` is the prompt text, and `requestedSchema` asks for one required string. The current MCP specification is authoritative where it differs from this accepted design.